The builder method `proxy()` is how application code chooses a proxy for the Anthropic Java SDK client. It accepts a `java.net.Proxy` that holds the proxy's hostname and port. Without this call, the client's default is to use the proxy settings of the JVM, `-Dhttps.proxyHost` being one of them.

```java
import com.anthropic.client.AnthropicClient;
import com.anthropic.client.okhttp.AnthropicOkHttpClient;
import java.net.InetSocketAddress;
import java.net.Proxy;

AnthropicClient client = AnthropicOkHttpClient.builder()
    .fromEnv()
    .proxy(new Proxy(Proxy.Type.HTTP, new InetSocketAddress("proxy.example.com", 8080)))
    .build();
```